**Q: I'm starting on an iPhone app that uses Zoom's Video SDK, and I've got the Zoom plugin for Claude installed. Which parts of the iOS API does it think matter most?**

The Zoom plugin, a partner-built Claude plugin in the GitHub repository anthropics/knowledge-work-plugins, includes a file called the iOS Reference Map for the Zoom Video SDK. It names four API areas to focus on. The first is the session lifecycle together with the context models. The second is delegate callbacks, which report participant and media state. The third is the set of helpers for audio, video and share. The fourth covers chat/command and advanced control surfaces. The map sits at `partner-built/zoom-plugin/skills/video-sdk/ios/references/ios-reference-map.md` in that repository.